An esports replay tool sends 1920x1080 frames to a standard-tier Claude model (any model other than Claude 4.7 and later) and wants the returned points drawn on the full-size frame. The Claude API downscales such a frame to 1456x819, and the coordinates Claude returns are pixels in that smaller image.

Mapping them back takes two steps: clamp each value to the resized width or height, then multiply by the ratio of original to resized size. In Python:

```python
def to_original(x, y, original_width, original_height,
                resized_width, resized_height):
    x = min(max(x, 0), resized_width)
    y = min(max(y, 0), resized_height)
    x_original = x * original_width / resized_width
    y_original = y * original_height / resized_height
    return x_original, y_original
```

A point at (728, 273) becomes (960, 360) on the original frame. The resized dimensions must come from the limits of the model that was called, and they must be the size before Claude's padding.